A genealogy service produces family-history reports with a lead agent that splits the research into threads. The developer has two questions. Do the roster entries written as `{"type": "self"}` need their own list of archive sites? And can the final quality check open the links in a report to confirm them?

In a multiagent Claude Managed Agents session, the lead agent is the coordinator and the roster lists the agents it can call. `{"type": "self"}` entries follow the coordinator's web-tool settings, so the `allowed_domains` or `blocked_domains` set on the coordinator's `web_search` and `web_fetch` entries apply to them without a separate list.

The answer to the second question is no. The outcome grader, which grades the session's outcome, runs without `web_search` and `web_fetch`. The developer should not depend on it to search the web or load a URL, and any link checking belongs to an agent that has `web_fetch` enabled.